# Briefing: how the clinical-trial-protocol skill prepares and sizes Section 8

**Subject.** The clinical-trial-protocol skill in the anthropics/healthcare GitHub repository builds a preliminary trial protocol in steps and keeps its intermediate files in a `waypoints` folder. This briefing covers what Step 4 has Claude read and how much it is asked to write about efficacy.

**Which template is used.** The answer sits in `waypoints/intervention_metadata.json`. Its `protocol_template` field stores the template's path, which can point to `assets/[name].md` or to a file supplied by the user. A second field, `template_source`, records the origin as `"directory"` or `"user_provided"`, and its only purpose is logging and debugging.

**What is read first.** Ahead of writing Sections 8-11, Claude studies those sections of the template. It also goes through the two earlier outputs, `waypoints/02_protocol_foundation.md` and `waypoints/03_protocol_intervention.md`, looking especially at design, endpoints, population and the Schedule of Activities. The quality principles to carry into the writing are "comprehensive over brief, specific over generic."

**Length targets.**

| Part | Lines |
|---|---|
| Section 8, Study Assessments and Procedures | 800 |
| 8.1 Efficacy Assessments | 100 |
| Primary endpoint measurement | 40 |
| Secondary endpoint measurements | 60 |

**How the 60 lines are spent.** They cover 2-5 secondary endpoints, each treated individually. An entry names the endpoint and explains its measurement procedure at a level of detail similar to the primary endpoint's. It specifies the validated instrument by name, version and scoring, ties timing to the Schedule of Activities, identifies who performs the assessment and describes quality control.